**Reading the claims in a captured Claude Tag token**

An engineer debugging Federated agent access may want to see what a captured Claude Tag identity token says, and may find that `base64 -d` fails on it. The claims sit in the JWT's middle segment, which this Python one-liner splits out, pads and prints as JSON:

```bash
python3 -c 'import base64,json,sys; p=sys.argv[1].split(".")[1]; print(json.dumps(json.loads(base64.urlsafe_b64decode(p + "=" * (-len(p) % 4))), indent=2))' "$TOKEN"
```

The output is only a view of the claims, with no verification performed. The command works because `base64.urlsafe_b64decode` handles the payload's actual encoding, base64url.